**Q: If I branch off a Claude Code conversation, do I have to set the model and approve permissions all over again?**

Not with `/fork`. That command copies the current conversation into a new background session while the original keeps running. The copy begins with everything in the conversation up to that point, and it also carries over:

* the model
* the permission mode
* the effort level
* directories you added during the session
* "don't ask again" permission grants you added during the session

The copy gets its own row in agent view, the research-preview screen opened with `claude agents`. This applies while agent view is on. Sessions started with launch flags the copy wouldn't inherit, such as a replaced system prompt or a `--tools` allowlist, can't be forked.